# Porting notes: adding local sessions to a remote-only transcript fetcher (Python)

A fetcher built for remote (cloud) sessions in the Claude Compliance API needs three changes to its error handling before it can read local sessions, which run on users' machines.

**A second ID shape.** Remote IDs are `cse_` identifiers and local IDs are `clls_` identifiers. An ID that is not well formed for the endpoint gets 400 Bad Request, whereas a well-formed ID matching no readable session gets 404 `not_found_error`.

**No waiting for a start.** The remote code may retry `Remote session not found.` from `GET /v1/compliance/apps/sessions/remote/{session_id}/messages` when the session's `status` is `pending`, because such a session has no transcript until it starts. (That message also covers a `cse_...` session that does not exist or was deleted.) The retry must not be copied over. Local sessions are never `pending`, so `Local session not found.` has no transient form.

**A new endpoint-wide error.** `Local sessions are not available.` reports that the local endpoints, including the list, are unavailable to the parent organization. It is unrelated to the ID, may be temporary, and is unaffected by customer-side keys, scopes or settings. Status and type match the per-session error, so the code has to compare message text:

```python
def classify_local_error(status: int, body: dict) -> str:
    error = body["error"]
    if status == 400:
        return "fix_request"
    if status == 404 and error["type"] == "not_found_error":
        if error["message"] == "Local sessions are not available.":
            return "endpoints_unavailable"
        if error["message"] == "Local session not found.":
            return "session_unreadable"
    return "needs_review"
```

The final `needs_review` branch matters because messages might be reworded over time, while status codes and type values are part of the API contract. An unrecognized 404 text should reach a person instead of being sorted into either category.